The browser must not be redirected when a back end's attempt to push authorization values to `auth.claude.com` fails. In Sign in with Claude, which is in beta, the redirect to the authorization page depends on a `request_uri` from a successful call to `/v1/oauth/par`. Python code enforces the order by testing the `httpx.post` result before it reads that field:

```python
response.raise_for_status()
request_uri = response.json()["request_uri"]
```

The first line, `response.raise_for_status()`, is what halts the sign-in on an error response.